**The `tools` field of `mcp_toolset`**

`tools` on an `mcp_toolset` (the entry that configures one Model Context Protocol server's tools in a Messages API request) pins the server's list. Fill it by copying `tools` from the server's `mcp_tool_listing` response block, using the `mcp-client-2026-09-15` or `mcp-client-2026-11-21` beta header. The API then doesn't ask that server, returns no listing block for it, and uses exactly those entries with `default_config` and `configs` applied.

```json
{
  "type": "mcp_toolset",
  "mcp_server_name": "example-mcp",
  "tools": [
    {
      "name": "echo",
      "description": "Returns the text it receives.",
      "input_schema": {
        "type": "object",
        "properties": { "text": { "type": "string" } },
        "required": ["text"]
      }
    }
  ]
}
```